Regulatory compliance agents are described in Anthropic's guide "Scaling agentic coding across your organization" (insights as of August 2025) as agents that understand specific regulatory requirements, with GDPR, SOX, and HIPAA given as examples. The guide says they continuously audit codebases for compliance issues and automatically implement the required controls and documentation.